**Q: I was expecting the Common Room watchlist to show before-and-after values, like an opportunity's old stage next to its new one. It can do that, can't it?**

It can't. According to the watchlist skill, scores and CRM fields come back as current values with no history, so Claude is told never to present one as old → new. A score or intent jump, or a change in an opportunity's stage or amount, counts as a change only when a dated activity or signal inside the reporting window shows it. If no such dated evidence exists, the current value appears as context and isn't reported as a change.